**The `messages` array after a programmatic pause**

`messages` is the Messages API parameter that holds the conversation. In programmatic tool calling, Claude's code calls your tools from a code execution container (tool version `code_execution_20260120` or later). When the Claude API pauses on such a call, the next request's `messages` carries the full history in three parts:

1. The original user message.
2. The assistant message from the paused response, with its `text`, `server_tool_use` and `tool_use` blocks. The `tool_use` block keeps its `caller` field.
3. A new user message containing the `tool_result`.

The pending call times out after about 4 minutes, counted from when the code makes the call.